**Detecting a skill invocation in Claude Code's JSON output**

To tell from a shell script whether Claude Code used a particular Agent Skill, search its JSON output for a content item whose `.type` is `"tool_use"`, whose `.name` is `"Skill"`, and whose `.input.skill` equals the skill's name:

```bash
claude -p "$query" --output-format json 2>/dev/null | jq -e --arg skill "$SKILL_NAME" 'any(.messages[].content[]; .type == "tool_use" and .name == "Skill" and .input.skill == $skill)'
```

This check is specific to Claude Code, and other agent clients require their own. In a trigger eval script, the pipeline forms the body of `check_triggered`, a function expected to return 0 for an invoked skill and 1 in every other case.